**Q: We use dynamic headers for Claude Code's telemetry export, and I'd like them renewed more often. How frequently does the refresh happen now, and where do I change it?**

By default, Claude Code refreshes dynamic telemetry headers every 29 minutes. The interval comes from the environment variable `CLAUDE_CODE_OTEL_HEADERS_HELPER_DEBOUNCE_MS`, which takes a value in milliseconds and defaults to 1740000. A smaller number gives more frequent refreshes. For a 15-minute interval, set 900000:

```bash
export CLAUDE_CODE_OTEL_HEADERS_HELPER_DEBOUNCE_MS=900000
```

This variable is separate from the export schedules, which are set by `OTEL_METRIC_EXPORT_INTERVAL` for metrics and `OTEL_LOGS_EXPORT_INTERVAL` for logs.